**Do I have to opt in to dynamic workflows on a self-hosted Claude Managed Agents server, like I did for the web tools?**

No opt-in is needed. `web_tools.enabled` defaults to `false` unless you set another `web_tools` setting, but `workflows.enabled` (`CMA_WORKFLOWS__ENABLED`) defaults to `true`, so agents can start workflow runs on a freshly configured server.

Take care if you ever go the other way. Setting `workflows.enabled` to `false` stops agents from starting workflow runs, and it has a larger side effect: agents that have workflows then can't start sessions. If your aim is only to keep runs small, leave the feature on and lower limits such as `workflows.max_agents_per_run` (default `1000`) or `workflows.max_open_runs` (default `10`), both of which go down to `1`.